At most 2 label pills are visible on a line, with any others collapsed into "+N more"; the assignee avatar is 24px; the line itself is at least 40px high. Alongside these sit a bulk-select checkbox, a colored type icon, a clickable issue key, a truncated summary, a story points badge, a priority icon, a due date that is colored when overdue, and a drag handle of 6 dots shown on hover. These details define the backlog issue row in the build plan for Canopy, a JIRA-like app, found at `prompts/canopy/BUILD_PLAN.md` in Anthropic's archived anthropics/riv2025-long-horizon-coding-agent-demo repository.